**Keeping conversations and settings across a package switch on Linux**

Moving a Linux device between the standard and offline packages of Claude Desktop on third-party (3P) doesn't cost users their conversations or settings. An administrator can install the offline package over the standard one, or the standard package over the offline one. In either case, every user's conversations and settings remain in that user's `~/.config/Claude-3p` folder.